# Case study: finding the commit that broke a public marketplace

A team running a Claude Enterprise organization noticed that its `deploy-helper` plugin would be skipped at the head of a public GitHub marketplace, and had six candidate commits. They used the Plugins API's `validate_repository` endpoint to test each.

The request has two fields. `repository_url` is required and is the `https://` address of a public github.com repository. `ref` is optional and takes a branch name or a commit SHA of the full 40 characters. Left out or `null`, it falls to the branch a synchronization would read, which is usually the default branch.

```python
import time

client = anthropic.Anthropic()

for sha in candidate_shas:  # full 40-character SHAs
    report = client.organization.plugin_marketplaces.validate_repository(
        repository_url="https://github.com/example-org/claude-plugins",
        ref=sha,
    )
    print(report.commit_sha, report.valid)
    time.sleep(10)
```

The pause in this Python loop respects the cap of 10 validations a minute, which applies per organization and is shared with `validate_archive`; each call is also counted as a read. The key had `read:plugins`. `write:plugins` would have worked too, whereas `read:org_audit` or `read:compliance_org_data` alone would not.

Results were labeled by `commit_sha`, the commit validated, because the report's `ref` names a branch only and is `null` for a SHA (also for archives and unnamed default branches).

Early commits returned `valid: true` alongside a `plugin_warnings` entry, shaped `{name, warnings: [{message, error_code}]}`, with `marketplace_sync_plugin_unrecognized_keys` for unknown top-level keys in `plugin.json`. Warnings never affect `valid`, which requires only a well-formed `marketplace.json` and empty `plugin_errors`. The fourth commit flipped it to `false`: `plugin_errors` held a `{name, error, error_code}` entry with `marketplace_sync_bin_directory_not_allowed`, caused by a top-level `bin/` directory.